Zero retries in a month looked like good news on the reliability chart of a parcel-locker company. The chart, fed by a C# service, counts sessions whose status shows that they are waiting for another attempt. The flat line began on the day the support agent moved to a self-hosted Claude Managed Agents server.

The query filters on the `rescheduling` status, which never appears on a self-hosted server. A session that is retrying stays `running`, so the filter returns nothing whether or not retries happen.

Retries are visible in events. The service should watch for `session.error` events whose retry field has the type `retrying`. In the C# and Go SDKs that field is `RetryStatus`. Java and PHP call it `retryStatus`, and it is `retry_status` otherwise. Counting those events gives the chart real numbers again.